Besides financial metrics, the portfolio-monitoring skill in Anthropic's anthropics/financial-services repository covers operational key performance indicators (KPIs). These are customer count and revenue per customer, employee headcount and revenue per employee, backlog or pipeline, and churn or retention rates. The skill tells Claude to ask the user for them or to infer them from the data.